Federal legislation can be tracked in two ways in the catalog that Anthropic's regulatory-legal plugin keeps for its reg-feed-watcher skill (URLs verified as of May 2026). The narrower route is ready-made RSS at congress.gov/rss, limited to floor activity, most-viewed bills and bills presented to the President. The broader route reaches bills, laws and committee reports in JSON, after signing up for a free key at api.congress.gov/sign-up. That second route is the Congress.gov API, with the endpoint `https://api.congress.gov/v3/bill`.